The strongest evidence available when matching Common Room rep actions to deals by domain is finding the actioned contact, identified by `recordId`, on the opportunity itself. Without that, the link shows only that the rep worked someone at the same company. At this account level, an opportunity counts as influenced if any action preceded its close, and as sourced if a successful action of the agreed sourcing type hit the domain inside the lookback period ahead of creation; otherwise it goes unattributed. Claude applies these labels under path A of the Common Room plugin's roi-attribution skill.